`client.Beta.Vaults.Credentials.Update` rotates a credential in a Claude Managed Agents vault, for example after a token refresh. In the Go SDK the positional argument is the credential ID, and the vault ID is passed as `VaultID` inside `anthropic.BetaVaultCredentialUpdateParams`. This differs from `client.Beta.Vaults.Credentials.New`, where the vault ID is positional. New values go in `Auth` through the `OfMCPOAuth` variant; `rotated` below is a `*anthropic.BetaManagedAgentsMCPOAuthUpdateParams`.

```go
_, err = client.Beta.Vaults.Credentials.Update(ctx, credential.ID, anthropic.BetaVaultCredentialUpdateParams{
    VaultID: vault.ID,
    Auth: anthropic.BetaVaultCredentialUpdateParamsAuthUnion{
        OfMCPOAuth: rotated,
    },
})
```